No text comes back and the charge barely exceeds one cache read, yet the stored prompt prefix lives on through a pause in the conversation. A developer gets that result on the Claude Messages API by re-sending the last request with `max_tokens` set to 0 and without `stream`. Nothing in the prefix may be altered, not even one byte. This replay is the keep-alive, or pre-warming, request for the 5-minute prompt cache. It has to arrive before expiry, and it is refused for forced tool choice, structured outputs, `thinking.type: "enabled"` and top-level `compaction`.